**Connectors in a Claude Cowork vendor risk review**

Connectors let Claude work directly with the systems a team already uses. When setting up a vendor risk review in Claude Cowork, the user adds one connector for each tool Claude should use, with Google Drive and Microsoft 365 as examples. Permissions and access stay under the user's control. Claude is more powerful in this workflow when it is connected to those systems.